Pattern 22, "Absolute-sum gives O(K); compute the mean first", is among the verifier patterns of Anthropic's math-olympiad plugin. Before accepting that Σₖ Xₖ = O(1) is too hard because summing |Xₖ| gives O(K), the verifier separates Xₖ into mean plus fluctuation and computes the mean over the varying parameter. If orthogonality or equidistribution forces the mean to zero, the problem involves √K terms or better, not K terms of size 1, and the target should be rewritten. In the file's example, Weyl equidistribution gives mean(Xₖ) = 0 exactly, and the target becomes Var = O(1).